**The payment update form in Claude billing**

The payment update form holds the field for entering or changing a Tax or VAT ID once a paid Claude account has been set up. It opens when you click the "Update" button next to the payment method in Settings > Billing. Changes made to the ID need to be saved, and they carry forward to future billing cycles without altering invoices that were already completed.